A catering coordinator reads the draft that Claude produced after their brainstorming session. It says that she wants customers to edit orders, but she meant kitchen staff. She wonders whether to pass it along anyway.

In Anthropic's AI-native SDLC playbook, fixing this is her step. After Claude drafts intent.md, the Markdown proto-spec that describes an idea, the originator corrects anything Claude misunderstood. She changes "customers" to "kitchen staff" and checks the rest against what she meant. The product owner also reviews and corrects an agent-written intent.md before it is committed.

The file is then committed to the intent home, the shared, version-controlled location for these files. At that point the author and the timestamp join the record, so her name and the time are attached to the idea. The product owner picks it up from there.